Three strings cover the processing states of a batch created with the Claude API's beta Message Batches endpoint: `"in_progress"`, `"canceling"` and `"ended"`. Code that needs to know where a batch of Messages requests stands can compare against those values, using the spelling `"canceling"` with a single l. The field of the Message Batch object that carries one of them is `processing_status`.